**Stepping backward or forward through batch pages**

Going back one page in a Claude API listing of Message Batches requires the ID of the first item on the current page, which List Message Batches reports as `first_id`; send it in `before_id`. Going forward requires the ID of the final item in `data`, reported as `last_id`, which goes in `after_id`. The endpoint is `GET /v1/messages/batches` in the beta API reference. This example steps backward, with `$FIRST_ID` copied from the current page's `first_id`:

```bash
curl "https://api.anthropic.com/v1/messages/batches?before_id=$FIRST_ID" \
    -H 'anthropic-version: 2026-10-21' \
    -H "Authorization: Bearer $ANTHROPIC_API_KEY"
```